The setup component, `setup`, handles certificates in a Claude Enterprise MCP (Model Context Protocol) tunnel install. It generates a certificate authority (CA) and a server certificate for the proxy, `mcp-proxy`, signed by that CA. Using a setup token, it adds the CA to the tunnel, which lets Anthropic verify the proxy's certificate. Renewal happens through scheduled runs. Unless you use your own certificates, `setup` relies on the tunnel certificate API, which is in beta.